**Q: I keep seeing "Global Premier" next to the Claude Partner Network. I assumed it was an entry-level badge with no real bar to clear. Am I wrong?**

Yes, that has it backwards. Global Premier is the top tier of Anthropic's Claude Partner Network, and it comes with a specific threshold: it requires 1,000 certified practitioners. Bain & Company is an example of a firm at that level. It joined the Claude Partner Network as a Global Premier partner in an announcement made with Anthropic on August 25, 2026, alongside a global partnership between the two firms to help enterprises deploy AI.